The maintainer of an open-source mail server cares this week about one question only, which settings turn protections off when combined, and she would rather not sit through a full review. The attack surface analysis in the Claude Security plugin for Claude Code is divided into three stages, which run in this order:

1. Default attack surface reduction, for code that the default configuration reaches but default functionality never uses.
2. Early reachability audit, for sensitive code reachable before login or without the victim doing anything.
3. Configuration interaction audit, for combinations of options that silently switch off a security feature.

A user can ask for one or two of the stages alone. She can therefore request only the configuration interaction audit and leave the other two stages for another run.